**Q: To catch an N+1 regression, you look for one SQL statement repeating under a single request, right? Is that how the INC-2101 sample in "Ship Your First Managed Agent" does it?**

Yes, and it adds a timing clue. INC-2101 is a mock incident record in Anthropic's "Ship Your First Managed Agent" workshop (GitHub repository anthropics/cwc-workshops) about an N+1 query, where one query per request becomes one query per item. In that fictional case, this line repeated 10 to 20 times per request id:

```sql
SELECT ... WHERE cart_id = ?
```

The repetition started at the deploy timestamp. So the record relies on two signals together: the same SQL line appearing many times for one request id, and an onset that lines up with the deploy.